Something is stopping a cruise line's developer from saving a secret for a shore-excursion vendor, and the error doesn't say where the obstacle lives. He needs an order in which to search.

The error is `credential_host_restricted` (`400`) on a credential request in the Claude Tag API, which is in beta and limited to Claude Enterprise organizations. A domain entry, called a network rule in the message, blocks the vendor's host or the credential's token endpoint from some Bundle. To locate it:

1. List the organization's Bundles and read the domain entries of each one.
2. Look for a block entry that matches the host. Entries that require approval show up as block entries as well.
3. If nothing matches, look in claude.ai, since the API doesn't list Bundles that Claude Tag manages.
4. If claude.ai doesn't show the entry either, ask the Anthropic account team.